An agent with 60 custom tools could not mark all of them strict in one request on Claude 5.5 or earlier models, where the ceiling is 20. On Claude Opus 5.6 it can, since 256 strict tools fit, provided each schema meets the other JSON Schema limitations that still govern strict tool use and structured outputs. The caps on union-type and optional parameters also fall away on Claude Opus 5.6. These relaxed rules are known as the complexity limits.